**`anthropic_cloud`, `byoc` and `bridge` config types (Claude Compliance API)**

In environment activities from `GET /v1/compliance/activities`, the Claude Compliance API's `config` summary has one of three types:

- `anthropic_cloud`: an environment hosted by Anthropic. The Claude API calls this type `cloud`, and Claude Code calls it a cloud environment.
- `byoc`: a self-hosted environment run on the customer's own infrastructure, which is type `self_hosted` in the Claude API.
- `bridge`: an environment that represents a machine the customer runs, such as a laptop.